# Three Reclaim.ai workflows and the tool names that relate to them

The Reclaim.ai listing in the Claude marketplace gives three examples of the complex workflows that Reclaim.ai supports. It also names the tools available to Claude. The pairings below rest on the wording of the tool names, since the listing presents the names without descriptions.

**Finding time to meet with coworkers.** The names `find_open_time` and `suggested_times` refer to available time, while `search_contacts` and `get_org_relationships` refer to people. For the meeting itself, the list includes `add_event` and `add_video_conference`, and a separate tool is called `get_zoom_meeting_summary`.

**Resolving conflicts on a calendar.** Two names, `get_schedule` and `get_event_details`, concern what is already booked. Three others, `reschedule_event`, `cancel_event` and `change_rsvp`, concern altering an event or the reply to it.

**Blocking out time to get work done.** Here `find_open_time` is again the closest name, joined by `focus_stats` and `get_user_preferences`.

**What the three have in common.** Whichever workflow is involved, the listing states that all calendar changes are drafted so that the user can review them holistically. The user also has the option of a visual look at the optimized schedule before it is applied. Two tool names match this draft-then-apply pattern, `get_pending_changes` and `apply_changes`.